Two fields called `id` appear in a Claude Managed Agents webhook body, and they refer to different things. The top-level `id` looks like `whe_9d5c1f7e...`, identifies the event, and is the key for discarding retried deliveries. The nested `data.id` looks like `session_01XYZ...` in a session event and points at the resource that changed. That nested field is deprecated in favor of resource-named fields such as `data.session_id`. Neither can stand in for the other: the `whe_` value is not a session ID, and the session ID does not single out an event.